**Audit events in the Claude Agent SDK**

`tool_decision`, `tool_result`, `mcp_server_connection`, and `permission_mode_changed` are OpenTelemetry events from Claude Agent SDK agents. The first two record allowed and denied tool calls and their results, apart from some refused calls. `mcp_server_connection` records MCP server connections and connection failures. `permission_mode_changed` records permission mode changes made with `setPermissionMode()` or `set_permission_mode()`. After end-user identity has been attached as resource attributes, these events form a per-user audit trail that can be forwarded to a Security Information and Event Management (SIEM) platform.